**No warning for a mistyped cross-session setting on older Claude Code**

Writing `"reject"` for the setting that governs incoming cross-session messages drew no complaint on Claude Code releases older than v2.1.248. Those versions passed over any value they didn't recognize and said nothing about it. Starting with v2.1.248, the mistake produces a warning that lists `"accept"`, `"hold"`, and `"refuse"` as the permitted values of `crossSessionInbound`.